**Q: New sample just came off the sequencer, and I already have a resolVI model trained on an earlier slide. Is there a way to carry that model over to the new data?**

Yes, through query mapping, which maps new spatial data onto a trained model. The scvi-tools skill in the Bio-Research plugin (anthropics/knowledge-work-plugins) shows the steps in its spatial transcriptomics reference. Load the new sample with scanpy's `sc.read_visium`, copy `X` into `layers["counts"]`, prepare the query with `prepare_query_anndata`, and then load it with `load_query_data`, which returns a query model. Both calls take the trained resolVI model as `reference_model`:

```python
query_adata = sc.read_visium("new_sample/")
query_adata.layers["counts"] = query_adata.X.copy()

model.prepare_query_anndata(query_adata, reference_model=model)
query_model = model.load_query_data(query_adata, reference_model=model)
```

The resulting `query_model` is then fine-tuned on the new sample and used for predictions.